**Checking on a run from a status page**

How is the overnight job doing? A car-wash chain's developer answers that by keeping a home-made table of flags, updated whenever his script remembers to write to it. The table drifts, and it says nothing about usage.

Claude Managed Agents (beta) can report this directly. A session is one run of an agent, identified by an ID such as `sesn_011CZxAbc123Def456`. In the TypeScript SDK, `client.beta.sessions.retrieve` takes that ID and returns the session's details, including `status` and `usage`.

```typescript
const session = await client.beta.sessions.retrieve("sesn_011CZxAbc123Def456");
console.log(session.status, session.usage);

const sessions = await client.beta.sessions.list();
```

The second call, `client.beta.sessions.list()`, lists sessions and can be called with no arguments. The status page can use the list for its overview and call `retrieve` when a manager opens one particular run.